**Investment and maturity in enterprise generative AI: the starting point of Anthropic's Enterprise AI Transformation Guide**

Anthropic's Enterprise AI Transformation Guide opens with two figures that sit far apart. Its foreword, under the heading "The AI imperative: why the time to act is now," cites a finding that 92% of companies plan to invest in generative AI (GenAI) over the next 3 years. It pairs this with a second number: only 1 percent believe that their investments have reached full maturity. The first figure describes spending that companies intend to make, and the second describes how they judge the investments they have made. Anthropic follows the two numbers with its argument: "But investment alone won't get you there."

What the guide offers in response is a method. Anthropic says that, working alongside industry leaders such as Cox Automotive, Thomson Reuters and NBIM, it has developed an approach to driving enterprise AI transformation at scale. The description of that approach as "proven" is Anthropic's own.

The approach has three steps, taken in a fixed order:

1. Lay the foundation.
2. Launch a pilot.
3. Scale impact.

The sequence begins with organizational groundwork. In "Lay the foundation," an organization builds what the guide calls a solid AI foundation, which includes three elements: strategy development, stakeholder alignment and governance. Pilots come only in the second step of Anthropic's ordering, and expansion across the business comes last.